Before a quarterly operations review, a platform engineer is asked a simple question: which encryption keys and which storage buckets does the team's Google Cloud project have set for Claude, and what state is each region in? She wants one call that answers it.

The Claude API's beta Organization API has a read endpoint for this, named "Get Google-Managed Project Data Controls":

```
GET /v1/organizations/providers/google/projects/{project_number}/data_controls
```

She puts the project's number in place of `{project_number}` and sends the request. The response gives that Google Cloud project's encryption keys and storage buckets for Claude on Google Cloud's Agent Platform, together with the status of each region. Because the path names a single project, an engineer looking after several projects would send one request per project number.